**Q: Which field in the tool JSON marks a custom tool as background or non-blocking? I've stared at my Managed Agents tool schema and can't spot one.**

You don't need one. In Claude Managed Agents (beta, header `managed-agents-2026-04-01`), async tools require no change to a custom tool's definition. The tool stays on the agent exactly as you'd normally write it:

```python
{
    "type": "custom",
    "name": "deploy",
    "description": "Deploy a Git branch to staging",
    "input_schema": {
        "type": "object",
        "properties": {
            "branch": {"type": "string", "description": "Branch name"},
        },
        "required": ["branch"],
    },
}
```

The switch lives elsewhere: you turn on async tools when you create the session for that agent. Your client then runs the tool in the background and can message the agent in that session while the tool is still working.